**`permissions.defaultMode` and Claude Code background sessions**

`permissions.defaultMode`, a setting in settings.json, is honored by background sessions launched from `claude agents` as of Claude Code 2.1.143. Previously it was overridden to auto mode for those sessions. The release brought a related change for background sessions that go idle: after waking, they preserve the model and effort level the user set.